When reviewing a Terraform change for Claude Managed Agents on Amazon Bedrock, scan the Anthropic provider block for arguments that this platform doesn't offer. There are five. Two of them carry a key or a token (`api_key` and `auth_token`), one pins a credential profile (`profile`), one holds an organization ID (`organization_id`), and the last is `base_url`. Any of these in a block with `platform = "bedrock"` should be removed, since none is available there.